**Why a `top_p` of 1 fails on Claude Opus 4.8**

The description of `top_p` permits 0.99 or more, yet sending 1 to a Claude 4.7 or later model, such as Claude Opus 4.8, returns a 400 error. In Claude API version `2023-06-01`, those models and Claude Mythos Preview allow a single value, 0.99, for `top_p`. They likewise allow only 1 for `temperature` and no value at all for `top_k`, answering anything else with a 400 error. This combination is rejected:

```json
{
  "model": "claude-opus-4-8",
  "top_p": 1
}
```